**Q: In a `fallback` block, `from.model` sometimes shows the alias I sent and sometimes a canonical id. Is that a bug?**

That is the intended behavior. In a beta Messages API response, a `fallback` block marks a handover between models, and its `from` field (`BetaFallbackInfo`) names the model that declined at that hop. The form of `from.model` depends on which model declined:

- If it was the model you requested, `from.model` echoes the top-level `model` string exactly as you sent it, whether that was an alias or a canonical id.
- If it was a fallback model, `from.model` is that model's canonical id.

An alias can therefore show up only when the requested model is the one declining and you named it by alias in the request.